A developer at a recruiting firm separates the pieces of his prompts with blank lines and rows of dashes. Each prompt holds directions, a job posting and a candidate's resume, and he wants one consistent rule that his whole team can follow when prompting Claude.

The rule for structuring a prompt on Claude Platform uses XML tags, which are labels in angle brackets. It has two halves: wrap each part of the prompt in its own tag, and name the tag for what's inside it. A three-part prompt therefore gets three tags:

```text
<instructions>
List the requirements in the posting that the resume meets.
</instructions>

<job_posting>
(text of the posting)
</job_posting>

<resume>
(text of the resume)
</resume>
```

Giving every part its own tag keeps the pieces separate, and the descriptive names let Claude know which piece is the posting and which is the resume.